**`code_execution_tool_result` content block**

`code_execution_tool_result` is a content block in a beta Claude Messages API response (`POST /v1/messages`) that reports the outcome of the code execution tool. Along with `tool_use_id`, it has a `content` field holding a `code_execution_result`, an `encrypted_code_execution_result`, or a `code_execution_tool_result_error`. The error object's `error_code` has four possible values: `invalid_tool_input`, `unavailable`, `too_many_requests` and `execution_time_exceeded`.